An invoice-extraction pipeline worked for months, then began failing on harmless documents right after the team named a backup model for declined requests. Nothing was refused, so the errors look puzzling.

The cause lies in how server-side fallback (beta on the Claude API, header `server-side-fallback-2026-07-01`) treats a `fallbacks` list. Before the first model runs, the API checks the request against every model named. Once each attempt's settings resolve, the request has to be one that each model would accept directly. The team should fix or remove whichever entry fails that test.

Schemas have a quieter failure. The API may accept a schema that it cannot enforce on one of the fallback models. In that case neither that model nor any later entry gets an attempt, and the pipeline receives the refusal.